# Questions and answers: what to check and whom to ask about EFS problems

These answers are for platforms that offer Enterprise Frontier Safeguards (EFS) to their customers on Claude Platform. The eligibility list is what a platform matches customers against, and a mark records a customer as eligible.

**A request to mark a customer returned a 403 error. Is there a setting to change?**
Ask your Anthropic account team. The exception is a platform whose customers apply to Anthropic directly. Such a platform doesn't mark customers, so the 403 is expected.

**The request for the newest list version came back with an empty `data` list. Should we escalate now?**
Check a few things first, the same ones as for a 404 on that request. Make sure the credential isn't from your internal organization. Then confirm that your organization is approved to offer EFS and has accepted the EFS terms, since the download needs both. If the list is empty or the error continues, ask your account team.

**The Claude Console shows no Eligibility list version control. Whom do we contact?**
Start with the API. The Console can't record a list match in that case, so mark a listed customer with the API. If the control is there but lacks the version you matched against, match the customer against the newest list first.

**Encryption keys is missing from the Console. When do we ask for help?**
Verify your Organization Admin role and that **Organization** is selected on the **Data retention** page. Go to your account team or support if it is still missing a day after you got EFS access.

**A customer who applied directly has an empty `programs.efs` status. Who knows why?**
It can be empty until Anthropic approves them. Re-read their user profile without any `user-profiles-` beta, then ask the customer where their application stands.